`binary` is the metric kind that takes priority for the headline of a hillclimb report, the report on a loop that changes a Claude-powered app and rescores it on a fixed eval. With multiple metrics, the first `binary`-kind entry of `metrics` in `_state.json` leads. If no entry is binary, `metrics[0]` does, so the list should be ordered deliberately. Below, `pass` is the headline despite coming second:

```json
"metrics": [
  {"id": "quality", "kind": "judge"},
  {"id": "pass",    "kind": "binary", "label": "Pass"}
]
```